**Interpreting an empty list after a revocation call**

Revoking a connection that has already ended, passing an ID that is unknown or owned by another app, and ending a token without ending its connection all look the same in Claude Platform OAuth, a Beta Service. In each case `https://auth.claude.com/v1/oauth/revoke` answers HTTP 200 with an empty list and no explanation. A request that did end connections names them, with IDs like `ocon_01HV9Z`, in the same field, `revoked_connection_ids`.